**Storing a Claude Code session under `/srv/tenant-a/projects/work/`**

Suppose a session's transcripts and auto memory should land in `/srv/tenant-a/projects/work/`. The path has two chosen parts: `/srv/tenant-a`, which is the value of `CLAUDE_CONFIG_DIR`, and `work`, the directory name inside `projects/`, which is the value of `CLAUDE_CODE_PROJECT_DIR_NAME`. On Claude Code v2.1.234 or later, set them in the environment that starts `claude`, since the directory-name variable is never read from a settings file `env` block:

```bash
CLAUDE_CONFIG_DIR=/srv/tenant-a CLAUDE_CODE_PROJECT_DIR_NAME=work claude
```